An invoice-extraction service that feeds structured-output JSON straight into its parser needs one more step on Claude Sonnet 5.6. Now and then a response doesn't fit the schema, and the service should detect that before parsing. An agent about to run a strict tool call needs the same check. On Amazon Bedrock, the mismatch arrives as an error. Otherwise, the place to look is the response's stop reason, which can be `schema_enforcement_failed`, a value that never appears with Claude Sonnet 5.5.